**Five services, five languages, all streaming from Claude. Is there one name for "the API sent an error in the middle of the stream"?**

There isn't a shared name. Each Claude API SDK surfaces an error event in a stream in its own way:

- **Go:** check `errors.As(stream.Err(), &apierr)`, where `apierr` is a `*anthropic.Error` variable.
- **Java:** catch `SseException`.
- **PHP:** catch `APIStatusException`.
- **Ruby:** rescue `APIStatusError`.
- **Rust:** match `StreamError::Event(error)`.

PHP and Ruby use the same class for ordinary error responses, while Java and Rust give stream events a dedicated type or arm. In all five, the event won't match a status-specific handler, because its HTTP status is the stream's 200 or is missing.